# Lawyer and non-lawyer readers of an AIA: a comparison

The `aia-generation` skill, part of the `ai-governance-legal` plugin in Anthropic's claude-for-legal repository, presents uncertain dates and thresholds differently depending on who uses it. It reads the role from `## Who's using this` in `~/.claude/plugins/config/claude-for-legal/ai-governance-legal/CLAUDE.md`.

Two tags mark the uncertainty in question. `[verify]` labels model-knowledge citations that are real but should be checked, such as effective dates, regulator guidance, specific delegated or implementing acts, harmonized standards, EEOC guidance, NYC DCWP rules, Colorado AI Act provisions and anything post-2023. `[verify-pinpoint]` labels pinpoint cites, such as EU AI Act article numbers, annex references, Colorado AI Act subsections, NYC LL 144 rule sections and sub-paragraph letters, which the skill rates as the highest fabrication risk and wants checked against a primary source every time.

| | Lawyer role | Non-lawyer role |
|---|---|---|
| Uncertain date, deadline, phase-in, threshold or effective date | Stated inline with the `[verify]` treatment | Replaced with wording such as "effective date: confirm with counsel" or "threshold: confirm with counsel" |
| Where the uncertainty appears | Beside the assertion | Collected in a closing section of the AI impact assessment |
| Reasoning given | Lawyers know what the tag means | A reader could mistake a flagged best guess for a checked fact |

The skill illustrates the risk with a CISO who does not know the tag. To that reader, "effective February 1, 2026" with `[verify]` attached simply reads as "effective February 1, 2026".

For non-lawyers, the closing section is titled "Things I'm not certain about — ask your attorney to confirm before relying on this:". Each entry has three parts: what was said, what is uncertain about it, and why it matters to the assessment.